**Sending JavaScript changes over the air**

The sole developer of a conference app built with Expo finds a typo in a screen and an outdated image. He wants a way to send JavaScript and asset changes to the app over the air, and he hasn't set that up yet.

The Expo plugin for Claude covers this with the eas-update skill. According to the plugin's marketplace listing on claude.com, the skill is for configuring and using EAS Update, which delivers over-the-air (OTA) JavaScript and asset updates with expo-updates and EAS CLI. The listing marks it "EAS service (paid)".

The skill's description says to use it when setting up OTA updates or when running this command, among other cases:

```
eas update:configure
```

His situation is the first of those cases, a new OTA setup, so eas-update is the matching skill. He should account for EAS Update being a paid service.